**Agent time sheet, status history and leg reports in Zoom Contact Center**

An agent's time sheet reports come from `GET /contact_center/analytics/agents/time_sheets` (`listAgentTimeSheet`) in the Zoom Contact Center API. Status history reports use `GET /contact_center/analytics/agents/status_history` (`listAgentStatusHistory`), and agent leg reports use `GET /contact_center/analytics/agents/leg_metrics` (`listAgentLegMetric`). These three are not part of Reports V2 (CX Analytics). In the endpoint inventory of the partner-built Zoom plugin (anthropics/knowledge-work-plugins), they belong to a group of 7 GET operations tagged "Reports(Legacy Reports)".